**Four things requesters say, compared with how the triage skill responds**

The use-case-triage skill belongs to the ai-governance-legal plugin in Anthropic's claude-for-legal repository. It sorts AI use cases into approved, conditional or not approved, using the company's use case registry (its record of decided positions). The skill lists four remarks as edge cases and tells Claude how to treat each.

| What the requester says | The skill's position | What Claude is told to do |
|---|---|---|
| "We're already doing this" | Running without an assessment is a gap to document, not to wave through. | Say plainly that this is retroactive triage, and search the registry for an entry covering the deployed version before classifying from scratch. |
| "It's just internal" | Internal AI that affects employees through screening, monitoring or evaluation is often higher-risk than customer-facing AI. | Flag the point if the user implies that internal scope lowers the risk. |
| "The vendor says it's safe" | A vendor's representations don't substitute for the company's own impact assessment. | Flag it, especially for anything in the elevated or high governance tier. |
| "We're just piloting" | A pilot that touches real employee or customer data is not exempt from triage or impact assessment. | Apply the same classification, and if the conditions include an impact assessment, the pilot should have one too. |

Governance tiers are the Standard, Elevated and High levels defined in the plugin's CLAUDE.md practice profile, and they determine who signs off.

The remarks differ in what they change. Only the first adds a search ahead of the normal triage. The internal and vendor remarks each call for a flag, and the pilot remark leaves the classification as it would otherwise be. For the vendor case the skill supplies this wording: "The vendor's position doesn't substitute for your own assessment — especially for anything in the elevated or high tier."